A support-tools developer, Ravi, displays notes that one agent session sends another, and he strips the wrapper tags with a regular expression. He has also noticed Claude responding to details that his panel never showed.

In the TypeScript Agent SDK, a `peer` origin's `body` field (Claude Code v2.1.205 or later) replaces the regex. It holds the text between the `<cross-session-message>` or `<agent-message>` tags in the message text, `message.content`. The field can be absent, in which case Ravi should render the message text as plain text, with its tags and any notes. Before Claude Code v2.1.299 he should do that for every peer message, since a merged turn's `body` contains only the first message.

The unexplained details have a likely cause too. Claude can read more than `body` contains, because the message text can also include notes that Claude Code or the desktop app adds.